Plain `http` works for the console address of a self-hosted Claude Managed Agents server in two cases only: `localhost` or a loopback address. Any other host needs `https`. The address also can't include a path, so `https://cma.example.com` is the right shape. These rules apply to the address that risk detection email alerts link to, which is the setting `console.url`.